Autosheet is a plugin that lets Claude run a specialized spreadsheet agent in Google Sheets. Its Claude marketplace listing says that teams use it "wherever work lives in a spreadsheet". The listing names five example fields, which are accounting, finance, HR, inventory and education, and it leaves the list open by adding "and more".